**Can a Team or individual account use the Claude Tag API?**

*Q: We're a small shop and I'd like to script how Claude behaves in our Slack. I found something called the Claude Tag API. Can anyone call it, and is it stable yet?*

A: Access is limited to Claude Enterprise organizations, so an organization that isn't on Claude Enterprise can't use it. The Claude Tag API is also still in beta, and its beta header is `experimental-claude-tag-2026-10-21`. In the Python SDK the methods sit under the beta namespace, for example `client.beta.organization.claude_tag.slack_channels`. If your organization is on Claude Enterprise, the API lets you change the settings that decide whether Claude is on in Slack and how it behaves there.